Before rolling out Claude for M365, an administrator should know the path that prompts, document content, and responses take among the Office add-ins, Claude, and the organization's own infrastructure. That path depends on the deployment mode, Anthropic first-party or third-party platform, so the diagram to study is the one drawn for the chosen mode. Anthropic keeps these architecture diagrams in its Trust Center resources, where the filter text to use is "Claude for Excel, PowerPoint, Word".